`talent-scan.md`, the file that defines the `talent-scan` command for the chief of staff agent in Anthropic's `anthropics/claude-cookbooks` repository, is written in Markdown. It opens with front matter, a block of metadata set between two `---` lines, and that block holds exactly two fields, `name` and a one-line `description`:

```
---
name: talent-scan
description: Scan the talent market for specific roles and provide hiring recommendations
---
```

Everything after the closing `---` line is the prompt body.